**Review comments: team setup notes for Claude Code mods**

The notes under review tell new teammates how to add mods, the plugins that change how Claude Code looks and behaves.

> Install our chart mod: `claude plugin install token-chart`

**Comment 1.** Add the marketplace. A mod installs as a plugin from a marketplace, written as plugin name, `@`, marketplace name: `claude plugin install token-chart@your-org` in the shell, or `/plugin install token-chart@your-org` in a session. Add a warning as well. A mod runs with the user's permissions and can read and write files, start processes, and make network requests, so teammates should install only from authors and marketplaces they trust.

> Anthropic's supported add-ons are in `anthropics/claude-code-playground`.

**Comment 2.** "Supported" is wrong. The mods in that repository's `claude-code/mods` directory are samples, shared as they are, without support. Each is a complete plugin with a README on how it was built. They run with the user's permissions too, so suggest listing a sample's hooks and calls before loading it.

> `token-weather` replays edits.

**Comment 3.** Two samples are mixed up here. `token-weather` draws a forecast of the context window above the prompt. The one that steps through the file edits Claude made in the last turn is `replay-theater`, through its `/replay` command.

> Install the samples, then delete the clone.

**Comment 4.** Remove the last step. Keeping a sample means adding the clone's `claude-code/mods` directory as a marketplace and installing from `claude-code-playground-mods`. Since that marketplace points at the clone, deleting or moving it stops the mod from loading.